On a film shoot, a Claude agent reconciles crew expenses, and the line producer insists that only the production accountant ever moves money. The developer isn't sure which tools to hand the agent.

With Anthropic's "Payments, account numbers, and financial records" block in the system prompt, an agent that works with payments should match one of three setups:

1. It must never pay.
2. Its only payment tool waits for a person's approval.
3. It is meant to send payments.

The shoot is the first case. The agent gets a tool that requests or queues a payment, which the accountant later releases, and it gets no tool capable of moving money. The full block stays in place, including its sentences telling Claude to prepare the request and leave the release to a person. Since the block guides Claude and enforces nothing, the tool list is what keeps payments out of the agent's reach.